**Q: I assumed the `description` in an Agent Skill was just a label for humans browsing the folder. Does Claude care what I put there?**

Claude depends on it. The `description` field, in the YAML frontmatter of the Skill's `SKILL.md`, is what makes discovery possible, meaning it lets Claude recognize that the Skill applies to a request.

Cover two things in it: what the Skill does, and when to use it. The second part should name specific triggers or contexts. Be concrete and include key terms. A spreadsheet Skill, for instance, can say that it creates pivot tables and generates charts, then mention Excel files, tabular data and .xlsx files as occasions for use.